A 400 error reading `tool_choice: type "tool" and "any" are not supported for this model.` means that a request tried forced tool use on Claude Sonnet 5.6, which doesn't support it. Teams meet this breaking change when they move from Claude Haiku 4.5, Haiku 5.5, Sonnet 4, Sonnet 4.5, Sonnet 4.6 or Sonnet 5. Check token counting calls as well as message calls, because both fail. The setting to look for is `tool_choice` with type `tool` or `any`, written `ToolChoice` in Go and C# and `toolChoice` in PHP and Java.